**Q: On a fresh machine, my first `claude -p` run fetches our plugins but doesn't seem to use them. Shouldn't a fetched plugin load right away?**

Not necessarily. Claude Code 2.1.335, from December 3, 2026, changed how plugins fetched during a headless first start behave. Headless here means a run with `-p` or through the Agent SDK. Plugins fetched during that first start may not load until a later start or an SDK reload.

An automated job therefore shouldn't count on a plugin being loaded in the same first run that fetched it. With `claude -p`, the plugin may only be there on a later start. With the Agent SDK, a later start or an SDK reload is the point to expect it.